**Where the model check shows up in practice**

The model check, the Claude API's test of whether the current model reads a replayed `thinking` block, matters to any harness that routes one conversation to more than one model. Typical designs are a cheaper model for easy turns, a fallback for when the primary model is unavailable, and an upgrade from the model the conversation started on, such as Claude Opus 5 to Claude Fable 5.1. It shares the response with the prefix check, which tests for edited history.